A tide-table app has an agent that regenerates harbor data, commits it, and then fails to send the commits anywhere. The team wants it to write to one branch, `staging`, plus any branch it creates in a `harbors` folder.

A self-hosted Claude Managed Agents server lets agents push only to branches named in `git.allowed_push_refs` (`CMA_GIT__ALLOWED_PUSH_REFS`). The setting has no default, so pushing is impossible until the operator fills it in. Every entry sits under `refs/heads/`, and the final character matters:

- `refs/heads/staging` has no trailing slash, so it permits that single branch.
- `refs/heads/harbors/` ends in `/`, so it permits every branch beneath it.

No entry can unlock two kinds of push. The server always refuses one that deletes a branch, and one that changes something other than a branch, such as a tag.